To learn how many tokens a message contains ahead of sending it to Claude, a developer can ask the Claude API for the total first. This job belongs to the Token counting API. Token counting first appeared on November 1, 2024, and its beta header requirement ended on December 17, 2024.